**Q: I assumed each site files its serious events with FDA itself. Does Anthropic's clinical-trial-protocol skill set it up that way, and what deadlines does it give?**

It does not. The clinical-trial-protocol skill (anthropics/healthcare repository) assigns FDA safety reporting to the sponsor, who submits IND Safety Reports for drugs (21 CFR 312.32) or IDE reports for devices (21 CFR 812.150).

For serious adverse events (SAEs) that are unexpected and related to the intervention, the skill gives two clocks. Fatal or life-threatening ones need an initial report in 7 calendar days, with 15 days for the follow-up. All other unexpected related SAEs are due in 15 calendar days. A summary of SAEs also goes into the IND or IDE annual report. These timelines appear in a preliminary protocol that is not regulatory or legal advice.